For people who want to manage and query the data they keep in Zite from within Claude, the Claude marketplace on claude.com has a plugin entry named simply Zite. That purpose is stated in the entry's own tagline, "Manage and query your Zite data". Visitors to the page find a link labeled "Add to Claude", along with a short description and a list of the plugin's tools.